**My understanding is that a paused Managed Agents deployment always comes with a reason, and an active one never does. Correct?**

Yes. In Claude's beta Deployments API, `BetaManagedAgentsDeploymentPausedReason` explains why a deployment is paused, and it is non-null exactly when `status` is `paused`. Since the only other status is `"active"`, an active deployment has a null reason.

The reason takes one of two forms:

```
BetaManagedAgentsDeploymentPausedReason =
  BetaManagedAgentsManualDeploymentPausedReason
  or BetaManagedAgentsErrorDeploymentPausedReason
```

The first variant is the manual reason and the second is the error reason. Checking which of the two you received tells you whether the deployment's pause was manual or came from an error.